For zero data retention (ZDR), citations is listed as eligible. Citations is the stable Claude API feature that grounds a response in documents you provide and returns the exact passages supporting each claim. The eligibility carries one qualification: restrictions apply to Covered Models. A developer who relies on ZDR therefore cannot treat the eligibility of citations as unconditional, because the model chosen for the request matters.